The clean-data-xls skill from Anthropic's anthropics/financial-services repository directs Claude to look for two sorts of duplicate: rows that are exact copies, and near-duplicates whose differences are in case or whitespace. It also has Claude find blanks, meaning empty cells in columns that are otherwise populated, and mixed-type columns. Its example of a mixed-type column is one that is 98% numbers but has 3 text entries.